The major version of the Anthropic Java SDK (`com.anthropic:anthropic-java`) decides which Claude API version an application's requests use. Each request to the Claude API is made under an API version, and the SDK sends the one that was current on the day its major version was released. Adopting a newer API version therefore means upgrading the dependency to a new major release of the SDK. The 3.x line is an example: it began with 3.0.0, the first release to use API version `2026-10-21`.